# Decision guide: `read_resource` tool or virtual mount

Skills served over the Model Context Protocol (MCP) are directories of files, headed by `SKILL.md`, that exist as resources on a server rather than on local disk. A host application must give its model some way to read their supporting files. The Implementation Guidelines of SEP-2640, the MCP Skills Extension (created 2026-04-23, Final), describe two ways. The guidelines are non-normative and leave tool structure, naming and routing to the host; their aim is that MCP skills share the loading and reading mechanics of filesystem skills and remain origin-tagged.

| | `read_resource` tool | Virtual mount |
| - | - | - |
| What the model uses | A tool with required string inputs `server` and `uri` | The host's file-read tool on a local-looking path |
| How the server is identified | The `server` input | One mount root per server |
| Directory listing | A call on a directory resource can route to `resources/directory/read` | `ls` of a mounted path becomes `resources/directory/read` |

**The tool** is general-purpose. Described as "Read an MCP resource from a connected server.", it reads any MCP resource, so it fits a host that wants resource access beyond skills.

**The mount** maps each server's `skill://` namespace to a virtual path and turns reads beneath it into `resources/read` calls, so no separate tool is needed. One rule is strict: the mount resolves reads on access and MUST NOT be filled by fetching a skill's files ahead of time.

Server identity matters in both designs because two servers may each serve `skill://refunds/SKILL.md`. A host can also separate them by rewriting URIs with a per-server prefix, by session scoping, or by another method suited to its architecture.

The directory row applies when the originating server declares `directoryRead`; the host SHOULD then surface directory navigation to the model.